**Q: Is most of the MCP contributor Discord locked down to maintainers, or can a regular contributor see what's going on?**

Public channels are the default. SEP-994, the Model Context Protocol (MCP) communication proposal created on 2025-07-17, lists what they cover:

- open community engagement and collaborative development
- SDK and tooling development discussions
- Working Group and Interest Group discussions
- community onboarding and contribution guidance
- office hours and maintainer availability

Private channels exist only as exceptions. A new contributor looking for onboarding help or maintainer office hours will find those in the public channels. Keep in mind that the server is meant for MCP contributors and isn't intended for general MCP support.